**Reading what a Managed Agents session has cost**

The amount a session has cost over all of its turns, calculated at public list rates, is reported by the Claude Managed Agents beta Sessions API as a `BetaMonetaryAmount`. That figure is not always present: it stays absent until cost tracking becomes available for the session, and its type also allows null. It appears in the session's usage object, `BetaManagedAgentsSessionUsage`, under the field name `list_cost`.